**The `--marketplace` option on the Claude Code install command**

`--marketplace <source>` is an option of Claude Code's plugin install command, available both in a session (`/plugin install`) and from the shell (`claude plugin install`). It names the source of a marketplace, which is a catalog of plugins, so that Claude Code can add a marketplace you haven't added yet and install a plugin from it in one command. The source accepts the same forms as `/plugin marketplace add`, such as GitHub `owner/repo`, a git URL, or a local path. Write the plugin name alone, with no `@marketplace` suffix.

```bash
claude plugin install deploy-helper --marketplace your-org/plugins
```